A failed scheduled run, a paused deployment and a freshly published agent version are all changes that an application built on Claude Managed Agents may need to act on. As of June 30, 2026, it could react to each one without polling, that is, without asking the API again and again for the current state. The notifications came through webhooks, in groups named deployment run events, deployment events and agent events.